`AnthropicInferenceAccess` shares its read scope with two other AWS managed IAM policies on Claude Platform on AWS, `AnthropicReadOnlyAccess` and `AnthropicLimitedAccess`. All three contain `Get*` and `List*`, so attaching any one of them lets the principal read every API resource apart from those under Safety Cases. When that scope is too wide, remove the managed policy and attach a custom policy that lists only the actions the principal needs.